The PaperOffice plugin, listed in the Claude marketplace, includes document intake among the things Claude can do. Claude can import documents and classify them, and it can manage their versions. It can also run what PaperOffice calls AI-OCR, where OCR means optical character recognition, on three kinds of content named in the listing: print, tables and handwriting.